An admin who has only registered a bucket hasn't yet started any record of Anthropic personnel's access to a workspace's data. For a company offering Enterprise Frontier Safeguards (EFS) on Claude Platform, Claude Platform on AWS, or Claude Models on Google Cloud (Anthropic managed), that record needs a workspace change: the bucket attached, a customer-managed key attached, Anthropic Human Review turned off, or EFS turned on. Either attachment can be refused by Anthropic as long as Human Review remains on. Any of the four, in a new or existing workspace, permanently enables the Compliance API record named Access Transparency there.